**Q: How do I switch on auto-resume in the Anthropic Python SDK? Can I nest it inside my own logging middleware?**

Pass `BetaAutoResumeMiddleware` when you build the client. It continues a turn that stopped early by sending follow-up requests:

```python
from anthropic import Anthropic, BetaAutoResumeMiddleware

client = Anthropic(middleware=[BetaAutoResumeMiddleware(max_resumes=3)])
```

Here `max_resumes=3` allows at most three resumes per turn.

Don't nest it. Add it directly to `middleware` or to `with_middleware()`. Wrapping it in another middleware breaks two things. Message threads (the beta feature that keeps a conversation on the server) do not resume, and tool runners (the SDK's helpers that run the tool loop) ignore the limits you set on it.